**Lab notebook: calibrating Claude's clicks on a 2560x1440 monitor**

Setup: a computer use agent on a standard-tier Claude model (not Claude 4.7 or later; limits 1568 px long edge, 1568 visual tokens), using a computer tool version earlier than `computer_toolset_20260801`. Full-size screenshots go back as `tool_result` content, and this tool version downscales them like any other image. The model asks to click (728, 600).

**Trial 1.** Assumed the long edge shrinks to 1568, giving 1568x882. Click landed near (1189, 980), left of and above the button. Tokens are `ceil(width / 28) * ceil(height / 28)`, which is 1792 for that size and over the cap. Claude takes the largest aspect-preserving size within both limits, and for most screenshots the token limit decides. The real size is 1456x819, the same result a 1920x1080 screenshot gets on this tier.

**Trial 2.** Divided by 1456x840, the size after Claude pads to multiples of 28. Click landed near (1280, 1029), still high. Padding sits on the bottom and right, the top-left origin stays put, and the padded size is never the divisor.

**Trial 3.** Clamped x and y to 1456 and 819, then applied `x_original = x * original_width / resized_width` and the same for y. Click landed near (1280, 1055), on target.

**Change adopted.** The harness now shrinks each screenshot to 1456x819 itself, adds no padding, and scales coordinates back to the screen as in Trial 3. That practice applies to every tool version. With `computer_toolset_20260801` or `browser_toolset_20260801` an over-limit screenshot cannot be left to the API at all: returned as a `tool_result`, it is rejected, not resized.